**`plugin.name` and `plugin_id_hash` on `claude_code.subagent_completed`**

`plugin.name` and `plugin_id_hash` are present on Claude Code's `claude_code.subagent_completed` OpenTelemetry event when the agent was provided by a plugin. Names of official-marketplace plugins appear verbatim. Other plugin names are replaced with `"third-party"` unless this environment variable is set:

```bash
export OTEL_LOG_TOOL_DETAILS=1
```